Five fields make up the body of each paging decision recorded under Anthropic's On-Call Kit: Values, Clause, Ambiguity, Ladder and Links. Above them sits a heading that tells a reader when the entry was made (`{{ts}}`), which signal it concerns (`{{signal}}`) and what was decided, written after the word DECISION as either "page @handle" or "no-page → morning log". This entry format is defined in `templates/paging-log.md` in the anthropics/oncall-kit repository.